**Company Header of the S&P Global IB/M&A tear sheet**

The Company Header is a key-value block of transaction-relevant identifiers that opens the investment banking / M&A tear sheet defined in S&P Global's tear-sheet skill. Its fields are company name, ticker and exchange, HQ location, year founded, approximate headcount, market cap, enterprise value and ownership. A private company shows its latest known valuation in place of market cap. Ownership is one of Public, PE-backed (private equity, with the sponsor named), Family or Other. For a private company, Claude is told to note "Private Company" prominently and to skip ticker and exchange.